When Ingrid's code-review agent runs, she can't see which files it opens, and failed runs hand back an empty string with no warning. A pattern from the April 2026 Claude Cookbook vulnerability detection notebook solves both problems for the Python Claude Agent SDK. It logs each tool call, gathers the text, and raises an exception on an error result:

```python
async def collect(stream: AsyncIterator[Message]) -> str:
    final = ""
    async for msg in stream:
        if isinstance(msg, AssistantMessage):
            for block in msg.content:
                if isinstance(block, ToolUseBlock):
                    print(f"  [tool] {block.name} {block.input}")
                elif isinstance(block, TextBlock) and block.text.strip():
                    final += block.text
        elif isinstance(msg, ResultMessage) and msg.is_error:
            raise RuntimeError(msg.result)
    return final
```

Each `ToolUseBlock` carries the tool's `name` and `input`, and each `TextBlock` carries `text`. The notebook's version also cuts long tool arguments to 120 characters before printing. Ingrid imports the message and block types from `claude_agent_sdk`, and `AsyncIterator` from `collections.abc`.